**`api.anthropic.com` and Claude Code's settings downloads**

`api.anthropic.com` is the host from which Claude Code in the terminal downloads Enterprise Admin Console settings. At each download, Claude Code sends the token it received when the developer signed in to the organization, and it gets back the settings for that developer. Anthropic records these downloads while usage analytics is on. A record includes the developer's Claude account ID, the time, and the Claude Code version.